**One registration or two while building Linked billing?**

*Our team lead insists that we can't test customer linking against the real app and must register a throwaway one first. Is that a hard rule?*

It isn't. With Linked billing, a beta feature that lets customers pay for the Claude usage in your product through their own Claude organization, every new OAuth app in the Claude Console starts in testing. You can try linking with your production app and its test users.

Registering a second app just for testing is also allowed. The two apps would be independent: each has its own connections, test users, status, and operator service account, which is the non-human account that bills your linked customers. A test app therefore needs a service account that isn't already the operator of another app.